The Azure plugin is an entry in the Claude plugin marketplace on claude.com. It integrates two components: the Azure MCP server and a set of specialized Azure skills. Its listing opens with the line "Transform Claude into an Azure expert" and says that the plugin combines these two parts "to move beyond generic advice." That characterization is the listing's own description of what the plugin does for Claude.